**`ANTHROPIC_GOOGLE_CLOUD_BASE_URL` and the workspace requirement**

`ANTHROPIC_GOOGLE_CLOUD_BASE_URL` sets the base URL for the beta SDK clients of Claude Models on Google Cloud (Anthropic managed), and setting it lifts the rule that a workspace ID must be supplied. With no base URL, the client needs `ANTHROPIC_GOOGLE_CLOUD_WORKSPACE_ID`, and when it has neither value it raises an error. Some routes are exempt from needing the workspace ID: organization-level ones, whose paths start with `/v1/organizations/`, and the user profile routes at `/v1/user_profiles`.